The same long style guide opens each of 2,000 headline-writing requests at a cycling magazine. The developer submits them to Claude in bulk and budgets as if every request after the first would reuse the guide cheaply.

Prompt caching, which reuses a shared prompt prefix marked with `cache_control`, does work in the Message Batches API, and its discount can stack with batch pricing. Hits aren't guaranteed, though. Batch requests run asynchronously and can be processed concurrently and in any order, so hits are best-effort. Typical hit rates range from 30 percent to 98 percent, depending on traffic patterns.

To improve the odds, the developer puts an identical block in every request's `system` list, shown here in Python:

```python
{
    "type": "text",
    "text": "<the entire style guide>",
    "cache_control": {"type": "ephemeral"},
}
```

A steady stream of requests also helps keep cache entries from expiring after their 5-minute lifetime.